# Review Notes: Server Discovery in an MCP Host Application

**Change under review.** The change adds a "browse servers" screen to our Model Context Protocol (MCP) host application. It calls the official MCP Registry, the centralized metadata repository for publicly accessible MCP servers, which is currently in preview.

**Comment 1 (blocking): wrong upstream.** The official MCP Registry is not intended to be consumed directly by host applications. A host application should consume other MCP registries, such as downstream marketplaces, via a REST API that conforms to the official MCP Registry's OpenAPI spec. Please point the screen at such a registry and write the client against that spec.

**Comment 2: ratings need a different origin.** The mockup shows community ratings beside each server. The official registry keeps its metadata deliberately unopinionated. It is meant primarily for downstream aggregators such as MCP server marketplaces, and those aggregators are the ones that can supply curation or additional metadata like community ratings. Choose a marketplace that provides them.

**Comment 3: the polling belongs elsewhere.** The change fetches from the official registry whenever the screen opens. The expected pattern is that downstream aggregators pull new metadata through the MCP Registry API regularly but infrequently, for example once per hour. Our application should read from the aggregator.

**Comment 4: the fallback has a cost.** The description proposes running our own copy of the official registry code if no marketplace suits us. That codebase is not designed for self-hosting, and its maintainers cannot support that use case. Should we fork it, maintaining and operating the fork would be entirely our job.